An app developer named Ingrid shrinks her Java build with ProGuard, passes settings through JVM system properties instead of environment variables, and needs control over HTTPS. She has been patching around the Anthropic Java SDK to make all this work.

Version 2.3.0 of the Anthropic Java SDK (2025-08-05) added native answers. It ensured compatibility with ProGuard, allowed configuring env via system properties, and added HTTPS config options. The release also introduced a retryable exception, allowed setting additional multipart body props, and added `put(String, JsonValue)` methods on both `QueryParams` and `Headers`, written together as `{QueryParams,Headers}#put(String, JsonValue)`. Upgrading to 2.3.0 lets Ingrid review which of her patches are still needed. The same release removed older deprecated models, so her model references need a check too.